**Q: Fields on `user_define_outcome` in `anthropic_beta_deployments`?**

There are three, all read-only. In the Anthropic Terraform provider's `anthropic_beta_deployments` data source, `user_define_outcome` sits under `items.initial_events`, the list of events sent to each session immediately after creation. Its attributes are:

- `description` (String): what the agent should produce, which serves as the task specification.
- `max_iterations` (Number): how many eval→revision cycles run before giving up.
- `rubric` (Attributes): how to grade the outcome, given as text or as a file reference.

Of the three, only `rubric` is a nested object. The `description` value is a plain string and `max_iterations` is a plain number.